A DevOps engineer runs Claude Code sessions on her company's own Linux machines through a self-hosted runner. The images have no GitHub command-line tool installed, yet a session manages to call the GitHub API, and she wants to know how and whether she can stop it.

Claude Code 2.1.326 added this by default. Self-hosted runner sessions on Linux and macOS that have no `gh` get a built-in `gh api`. It works via Anthropic, which adds the session's GitHub sign-in if there is one.

To turn the built-in command off, she passes this option:

```
--use-anthropic-gh false
```

The default concerns only Linux and macOS sessions where `gh` is absent.